**Installing the last Agent SDK release that still has V2**

Code that depends on the unsupported V2 session interface needs a TypeScript Agent SDK version from before the removal. No releases sit between 0.2.x and 0.3.142, since the version number jumped directly, so "removed in 0.3.142" and "last available in 0.2.x" refer to the same cutoff. Fixing the major and minor version to 0.2 gets the final V2-compatible release:

```bash
npm install @anthropic-ai/claude-agent-sdk@0.2
```